**Reading two error messages word by word**

Each of these SDK errors names the missing piece, and both point to an outdated way of calling Claude's prompt caching, the feature that reuses a repeated prompt prefix.

The Python SDK message is `AttributeError: 'Beta' object has no attribute 'prompt_caching'`. It comes from this line:

```python
client.beta.prompt_caching.messages.create(**params)
```

The TypeScript SDK message is `TypeError: Cannot read properties of undefined (reading 'messages')`, and its origin is the matching call:

```typescript
client.beta.promptCaching.messages.create(/* ... */);
```

The typical trigger in either language is an SDK upgrade or code taken from an outdated example. Prompt caching is available on `client.messages` without the beta prefix, so the replacement is `client.messages.create(**params)` in Python and `client.messages.create(/* ... */);` in TypeScript.

Since the method name says nothing about caching, the request itself carries the choice. The Messages API is opt-in: `cache_control` goes at the top level or on individual content blocks. A Python call with the top-level form looks like this:

```python
client = anthropic.Anthropic()

response = client.messages.create(
    model="claude-opus-5-6",
    max_tokens=1024,
    cache_control={"type": "ephemeral"},
    system="You are an AI assistant tasked with analyzing literary works.",
    messages=[
        {
            "role": "user",
            "content": "Analyze the major themes in 'Pride and Prejudice'.",
        }
    ],
)
print(response.usage.model_dump_json())
```

Managed Agents works differently: caching there is always on, so no opt-in step exists.